**Q: What should I send our customer so they can finish activating zero data retention? We found them on Anthropic's eligibility list.**

They have nothing to activate, because end customers take no action here. The remaining work belongs to you, the platform serving Claude to them. Offering zero data retention (ZDR) to an end customer found on the list takes three steps:

1. Match them against Anthropic's eligibility list.
2. Mark them as eligible. Marking needs the ID of the list version that you matched against, which starts with `elst_`.
3. Separate their traffic from the traffic of end customers who aren't eligible.

So far you have finished only the first step, and a match alone doesn't turn ZDR on.